**Q: I contract for two companies. Resuming a session from client A while set up for client B returns a 403 in Claude Code. Would choosing a different model get around it?**

Changing models won't help. In Claude Code and the Claude Agent SDK, continuing a conversation that came from another organization can cause a 403 error on any model. There are two ways out: use a credential from the organization where the conversation began, or start a new conversation if you can't access that organization.

Order matters here. First unset any key or token belonging to client B, because a credential from another organization can override your other credentials. Then authenticate to client A, which on your own machine means signing in to that organization.